A data engineer works partly on her laptop and partly on a remote build machine, and a teammate asks her where their prompts and snippets of code actually go when they use Claude Code in the Claude Desktop app.

For local sessions and SSH sessions in the Code tab, conversations and code context are sent to the model provider that the deployment configures. By default that provider is Anthropic's API, so a team that has configured nothing else is sending them there. If the deployment names a different provider, local and SSH sessions use it.

She adds one distinction so that the teammate doesn't overgeneralize: cloud sessions behave differently. They send conversations and code context to Anthropic's API, even when the organization routes them to a self-hosted environment.